**Q: I use the free plan on claude.ai. That lets me log in to Claude Code too, right?**

It doesn't, because the free claude.ai plan does not include Claude Code access. Claude Code requires one of these account types: Pro, Max, Ultra, Team, Enterprise, or Console.

There is another route besides those accounts. Claude Code can also be used with a third-party API provider like Amazon Bedrock, Google Cloud's Agent Platform, or Microsoft Foundry. From a free claude.ai plan, then, your choices are to get one of the six supported account types or to run Claude Code through such a provider.